**Seeing the block that was cut off when a Claude response paused**

A stop at the server timeout or at `max_tokens` can land in the middle of a block or in the gap between two blocks. In the first case, the Claude API's Resumable Messages beta shows the partial block from its beginning, under a type formed by prefixing `incomplete_` to the block type, as in `incomplete_text`. In the second case there is nothing partial to show and the list is empty. That list is the `incomplete_content` field.